**Q: Everyone on our team signs in to Claude Code with claude.ai accounts and nobody uses the Console. We can leave `platform.claude.com` off the firewall allowlist, right?**

No, keep it on the list. `platform.claude.com` does handle Anthropic Console account authentication, but it has a second job: for claude.ai accounts, Claude Code sends OAuth token exchange, refresh, and revocation to that same host. Both kinds of sign-in, Console and claude.ai, therefore require it.

Claude Code's first-run setup connectivity check also tries to reach `platform.claude.com`, along with `api.anthropic.com`. Allow the host in your proxy configuration as well as in your firewall rules.